**"Request timeout" and "Internal server error" in batch results**

An errored Message Batch result in the Claude API that shows the default message "Request timeout" describes a gateway timeout: its type is `timeout_error`, without the word "gateway", and the object is `GatewayTimeoutErrorObject`. The default message "Internal server error" goes with the type `api_error`, whose object is `APIErrorObject`. These messages are defaults whose wording can change, so matching on them is not reliable.